**Q: My General app for Zoom MCP exists and has its scopes. How do I get a user to approve it and come away with a code?**

Construct the Zoom authorization URL. The OAuth setup guide in the partner-built Zoom plugin (Anthropic's knowledge-work-plugins repository) gives this form, where you substitute your app's client ID and the redirect URL you set on the app:

```
https://zoom.us/oauth/authorize?response_type=code&client_id=YOUR_CLIENT_ID&redirect_uri=YOUR_REDIRECT_URI
```

Sign in as the Zoom user who should authorize the app and approve the requested scopes, which are the permissions the app asks for. Then copy the `code` value from the redirect URL. That value is the authorization code, which you exchange for tokens next.